**I'm new to the Zoom API and want to make a webinar from a script. I assumed I'd send a POST to something like /webinars with an ID I choose. Is that right?**

No. According to the REST API webinars reference in the partner-built Zoom plugin (anthropics/knowledge-work-plugins repository), the Zoom REST API creates a webinar under a user:

```bash
POST /users/{userId}/webinars
```

The placeholder in that path is a user ID, not a webinar ID. Paths that contain a webinar ID, such as `/webinars/{webinarId}`, are the ones used to get, update or delete a webinar that already exists.